**Who can bring claude.ai history into Claude Desktop on 3P**

Whether claude.ai history can be exported for import into Claude Desktop on third-party (3P) depends on the type of account. A personal account is always able to export. A member of a Team or Enterprise workspace has to wait for an owner of that workspace to switch on a setting that starts out disabled, and which HIPAA-ready organizations cannot switch on at all. That setting is called member data export.